A game studio of twelve people has decided which branch its releases ship from. Lucas, the technical director, wants that decision written where every AI assistant on the team can find it. He also expects the choice to change someday and wants the old answer preserved.

KoalaFix, a connector in the Claude marketplace that provides one shared memory for a software team, has two tools for this. The `remember` tool records a team decision, rule or fact under a name, and earlier values stay in its history, so a later change does not wipe out the first answer. The `verify` tool is for checking a fact afterwards. If Lucas checks months later and the fact's source still holds, `verify` marks that. If the source now says something different, `verify` records the new value.